**The Plugin object in a List Plugins response**

In an example response from List Plugins (`GET /v1/organizations/plugins`, Claude API, Claude Enterprise only), a Plugin object has `type` `"plugin"` and an `id` prefixed `plugin_`. Its fields include `name`, `display_name`, `description`, `components`, `content_scan`, `created_by`, `marketplace_id`, `owner`, `reach`, `manifest_version`, `organization_installation_preference`, `latest_version_id`, `served_version_id` and `served_version_pinned`. The version IDs are prefixed `pluginver_`. An excerpt:

```json
{
  "id": "plugin_01JyHfbRkZvD1gW7oTqXc3Ne",
  "components": [
    {"description": "description", "name": "review-pr", "type": "skill"}
  ],
  "latest_version_id": "pluginver_01KaZmQpRsTuVwXyZ2b4c6d8",
  "name": "code-review-helper",
  "type": "plugin"
}
```